Vault `environment_variable` credentials are where secrets for Claude Managed Agents belong. A memory store, the public beta collection of text documents that persists across sessions, is never the place for a credential, API key or token. Stored memories come back verbatim in future contexts, which means a key that was written a single time gets replayed into every later session mounting that store.